Shorter, project-based help from experienced pro bono consultants is what nonprofits would be matched with under a partnership with Taproot that Anthropic described as planned on October 26, 2026. The partnership would extend an existing program that puts 1,000 early-career fellows into at least 400 US nonprofits, among them food banks, art museums, and veteran support organizations, to build with Claude next to staff. That program is Claude Corps.